To compare intervention groups at baseline, a protocol uses descriptive statistics on characteristics that include demographics and laboratory measurements, and it states whether inferential statistics will be used as well. Where no such content applies, the writer marks it not-applicable. The instruction is Section 9.4.5, Baseline Descriptive Statistics, in the FDA clinical protocol template that comes with the clinical-trial-protocol skill in Anthropic's anthropics/healthcare repository.